**Q: What tone does the Brand Voice plugin recommend for discovery calls, demos and follow-up emails?**

The Tone-by-Context Matrix in Tribe AI's Brand Voice plugin for Claude Cowork has a row for each. The matrix combines three tone dimensions (formality, energy and technical depth) and adds a key principle per context.

- **Discovery calls:** Medium formality, Medium-High energy and Medium technical depth. The principle is "Ask more than tell".
- **Demos and presentations:** Medium-High formality, High energy and High technical depth. The principle is "Show, don't just describe".
- **Follow-up emails:** Medium formality, Medium energy and Low-Medium technical depth. The principle is "Add new value each touch".